WG Leads of the Model Context Protocol (MCP) Inspector V2 Working Group decide three things autonomously: meeting logistics and scheduling, proposal prioritization within the group, and triage and closure of in-scope SEPs (numbered MCP items such as SEP-2149). SEP triage and closure must come with documented rationale. Technical design within scope is decided by WG consensus, and approval of WG Members rests with WG Member sponsors.